A slide 10 inches wide and 7.5 inches tall is what PptxGenJS produces when its layout is set to `LAYOUT_4x3`:

```javascript
const pptx = new pptxgen();
pptx.layout = 'LAYOUT_4x3';
```

Claude must use this setting when it creates company profile slides under fsi-strip-profile, the skill for investment banking strip profiles in Anthropic's anthropics/financial-services repository (investment-banking plugin). The reason the skill gives is that the 4:3 aspect ratio is the standard format for investment banking pitch books.